A developer writing a Python tutoring app needs a small function that asks the local identity agent for a fresh token, to use when calling Claude. The agent belongs to Idira Secure Workload Access (SWA), and the token is a JWT-SVID, a short-lived JWT carrying the app's SPIFFE ID.

For Workload Identity Federation, this function is called a token provider. In Python it uses the third-party `spiffe` package, installed with `pip install spiffe`:

```python
from spiffe import JwtSource

AUDIENCE = "https://api.anthropic.com"

jwt_source = JwtSource()


def fetch_jwt_svid() -> str:
    svid = jwt_source.fetch_svid(audience={AUDIENCE})
    return svid.token
```

`JwtSource()` connects to the SWA Agent socket named in `SPIFFE_ENDPOINT_SOCKET`, so set that variable first. The braces matter, because `audience` takes a set of strings. The function returns `svid.token`, and the Anthropic Python SDK receives the function as `identity_token_provider` in `WorkloadIdentityCredentials`.